A greenhouse controller turns a grower's typed instructions into watering commands. Claude's output must match a schema that the developer defined, and a tool opens the valves. After a failed response, the developer is tempted to salvage whichever fields look usable and run the valves anyway.

The Claude API marks this case with `stop_reason: "schema_enforcement_failed"`, which means the output never matched the developer's schema. The application has two obligations: discard the output and execute no tools. In Python, the check belongs ahead of any parsing or tool execution:

```python
def handle(response):
    if response.stop_reason == "schema_enforcement_failed":
        return None  # discard the output, run no tools
    ...
```

This differs from `stop_reason: "tool_use"`, where Claude wants a tool called and the application executes it and continues. With `schema_enforcement_failed`, no part of the response should reach the valves.